Connecting Stripe or Meta to a Pushwoosh project from an AI client involves tools such as `connect_stripe_integration`, `connect_meta_integration` and `connect_meta_ad_accounts`. A fourth tool with the same prefix, `connect_legacy_email_template`, is named for a legacy email template. The plugin that lists these connection tools in the Claude marketplace is Pushwoosh ManyMoney.